**New task > Set up manually** is the option for creating a Claude Cowork scheduled task by filling in the details yourself. Reach it by selecting **Scheduled** in the left sidebar or under **Explore**, or by going to claude.ai/scheduled-task if **Scheduled** isn't visible. Enter the task name, the prompt describing what the task does, the approval mode, and the frequency, such as hourly, daily, weekly, on weekdays, or manually. A model and a folder for Claude to work in are optional. Then save the task.